**Okay, so my Flutter app has joined a Zoom Video SDK session. This is all new to me, so what is the app supposed to be doing while the session is live?**

Two things, in the lifecycle recommended by the Zoom plugin, a partner-built plugin in Anthropic's knowledge-work-plugins GitHub repository. After `joinSession(joinConfig)`, the app uses the audio, video, share and chat helpers, and it handles `EventType` callbacks. The workflow's event-handling step covers participant and session events as well as quality telemetry. In the plugin's sequence, this middle stretch looks like this:

```text
-> joinSession(joinConfig)
-> use audio/video/share/chat helpers
-> handle EventType callbacks
```